**Design note: detail panels for an organization admin tool (Anthropic TypeScript SDK)**

The tool shows a detail panel when an administrator selects a role, a plugin or a telemetry destination. Each panel is filled by a nested `list` method of the Anthropic TypeScript SDK. All four methods used here take the parent's ID first and a parameter object, written `{ ...params }`, second, so a panel can pass along the ID of whatever was selected.

```ts
await client.organization.rbacRoles.permissions.list(rbacRoleID, { ...params });
await client.organization.plugins.versions.list(pluginID, { ...params });
await client.organization.plugins.installationSettings.list(pluginID, { ...params });
await client.organization.telemetryDestinations.workspaces.list(destinationID, { ...params });
```

*Role panel.* The permissions of an RBAC (role-based access control) role arrive as an `RBACRolePermissionsPageCursor` from GET /v1/organizations/rbac_roles/{rbac_role_id}/permissions.

*Plugin panel.* Two lists appear here. Versions come from GET /v1/organizations/plugins/{plugin_id}/versions as a `PluginVersionsPageCursor`. Installation settings come from GET /v1/organizations/plugins/{plugin_id}/installation_settings as a `PluginInstallationSettingsPageCursor`. The panel also has a button for adding a version, which calls `client.organization.plugins.versions.create(pluginID, { ...params })`. That method uses POST on the same path as the version list and returns the new `PluginVersion`.

*Destination panel.* The workspaces of a telemetry destination are read from GET /v1/organizations/telemetry_destinations/{destination_id}/workspaces, and the result type is `TelemetryDestinationWorkspacesPageCursor`.

Each list has its own return type, so the tool keeps one handler per list instead of treating the four results as the same type.